Anthropic's pitch-deck skill, in the financial-services repository, adds specifics to two of its mandatory slide requirements. For text readability, its examples are white or light text on dark blue, dark green or black backgrounds, and black or dark text on white, light gray or light yellow backgrounds. For content boundaries, the rule that everything stays within the slide edges, it gives a footnote box width of about 32.5cm for 16:9 slides and about 24cm for 4:3 slides.